Login keys in Claude Code, such as `forceLoginOrgUUID`, come from the machine's MDM policy or managed settings file whenever the machine has one. This holds even for a key that remote settings also set, although remote settings normally rank highest among managed sources. Settings made in the claude.ai admin console are remote settings, so administrators should put login keys in the MDM policy or the file.